`aws-marketplace:Subscribe`, `aws-marketplace:Unsubscribe` and `aws-marketplace:ViewSubscriptions` are permissions for AWS Marketplace, AWS's store. Claude in Amazon Bedrock needs them because the first call to each Claude model in an AWS account can start a Marketplace subscription to that model. The account also needs a payment method set up for AWS Marketplace purchases. Only a model's first use in the account requires these permissions. After the subscription to every model the account will use is complete, an admin can remove them from the caller's IAM Identity Center permission set.